An IT consultant is planning Anthropic setups for two clients, each with internal tool servers on a private network. Before writing any Terraform, he has two questions: which part of a client's Anthropic account will own the connection, and can every client use it?

The connection is an MCP tunnel, which lets Anthropic reach MCP servers inside a private network; the Anthropic Terraform provider represents it with the `anthropic_beta_tunnel` data source. Ownership follows the credential. Tunnels are accessed with a workload identity federation token, and a tunnel belongs to that token's workspace, so he should choose a token from the workspace meant to hold it. Availability is limited: tunnels work only for organizations that Anthropic has enabled. For each client, he needs to establish that Anthropic has enabled the organization before he builds on tunnels.